**My team tweaks tool descriptions every week, and our Claude API chats can last for days. We aren't using the inline tools beta. How should we ship new wording to chats already in progress?**

Ship it only to new conversations. Without the beta header `inline-tools-2026-09-15`, no content block can change a tool's definition while keeping the same name. The other header for mid-conversation tool changes, `mid-conversation-tool-changes-2026-07-01`, only adds and removes tools by reference, meaning by name.

So freeze each tool's text for the life of a conversation: a running chat keeps sending the definitions it started with, and chats opened after your release get the new wording. Editing the entry in `tools[]` is a poor workaround, since it restarts the prompt cache and invalidates earlier thinking blocks.